Setup for the Code w/ Claude 2026 Makers Station projects takes four steps before the projects can be explored on the device. First, the user downloads the project files from the GitHub repo. Second, the M5Stack Cardputer is plugged into a laptop with the USB-C cable. Third, the user opens Claude Code and points it to the downloaded folder. Fourth, on-screen prompts guide the user through flashing the projects onto the Cardputer.